A request to set a Slack channel up through the beta Claude Tag API can succeed in part. The channel gets set up, and then the `settings` sent with it is refused. After this outcome the channel remains set up and none of its settings has a value. The API signals it with status 400 and the error code `slack_channel_set_up_settings_refused`.